**Troubleshooting: a Claude agent goes quiet while it uses tools**

*Symptom.* An agent built on the Claude API runs one tool call after another, and the user sees little or no text explaining what happened.

*General cause.* Claude's latest models are more concise than earlier generations. Their progress reports stick to facts and avoid self-congratulation, their tone is more conversational and less machine-like, and they might omit detailed summaries unless prompted for them. In a tool loop, Claude might therefore move straight from a tool result to its next action with no verbal recap.

*General fix.* Request the recap in the prompt:

```text
After completing a task that involves tool use, provide a quick summary of the work you've done.
```

*On Claude Fable 5.1.* During long tool-calling turns this model tends to write few progress updates, meaning short messages that tell the user how the work is going. The repair has two steps. First, search your prompt for any instruction that holds updates back and delete it. Then add an explicit request for updates.

*On Claude Fable 5.2.* Two behaviors can appear. The model sometimes writes few updates across a long run of tool calls, and it might issue its very first call without stating what it is about to do. Address each one by asking for an opening line and for regular updates. One possible wording:

```text
Before your first tool call, say in one line what you are about to do. Give regular
progress updates while you work.
```

*Which fix applies.* A summary after the task covers the end of the work. The opening line covers the start on Claude Fable 5.2, and update requests cover the middle of long turns on both Fable versions.